Darius is building a note-taking bot that sits in on his customers' Zoom calls. Those meetings belong to the customers' accounts, not his, and he wants to know whether his bot needs anything extra to get in.

It does. The zoom-meeting-sdk-web skill, part of the partner-built Zoom plugin in anthropics/knowledge-work-plugins, states that beginning March 2, 2026, apps joining meetings outside their account must be authorized. It gives two options for the Zoom Meeting SDK for Web, both passed to `ZoomMtg.join`.

The first is an App Privilege Token (OBF), which the skill recommends for bots, so it fits Darius:

```javascript
ZoomMtg.join({
  ...
  obfToken: 'your-app-privilege-token'
});
```

The second is a ZAK token, the host's token, meant for host operations:

```javascript
ZoomMtg.join({
  ...
  zak: 'host-zak-token'
});
```

The skill counts missing OBF/ZAK requirements among the common failure points.